`user_profile.program_status_updated` is the organization webhook event sent when a customer's Enterprise Frontier Safeguards (EFS) status might have changed. With the API, a platform subscribes by listing it in `enabled_events`, named `enabledEvents` in Java and PHP and `EnabledEvents` in C# and Go. In the Claude Console, the platform subscribes an endpoint to **Program status updated**. Organization webhooks are available only on Claude Platform, and an organization approved to offer EFS usually doesn't need to request access to them.